A solar-panel installer wants Claude available by default across its Slack channels. Its developer knows Slack's workspace ID, `T01ABCD2EFG`, but the Terraform workspace resource expects a different identifier, one that starts with `slws_`.

In Anthropic's Terraform provider, a data source converts one into the other:

```hcl
data "anthropic_beta_claude_tag_slack_workspace" "main" {
  find_one_by = {
    slack_workspace_id = "T01ABCD2EFG"
  }
}

resource "anthropic_beta_claude_tag_slack_workspace" "main" {
  id = data.anthropic_beta_claude_tag_slack_workspace.main.id

  settings = {
    enabled = true
  }
}
```

`find_one_by` locates the Claude Tag workspace, and the resource takes the result as its `id`. With `enabled = true`, Claude is on in every channel that sets no value of its own.

Before applying, check the Claude Tag spend limit if the workspace is newly connected, and add any stored settings to keep, since the first apply clears omitted ones permanently. The Claude Tag API is in beta, for Claude Enterprise organizations only.